**Questions and Answers: Debugging Material in the Zoom React Native Skill**

The `zoom-meeting-sdk-react-native` skill belongs to the partner-built Zoom plugin for Claude and supports React Native apps that embed Zoom meetings through the `@zoom/meetingsdk-react-native` package.

*Where is the quickest check when an integration is about to be tested or has broken?*
The skill ships a `RUNBOOK.md`, described as a 5-minute preflight and debugging checklist.

*What troubleshooting documents come with it?*
There are three. `troubleshooting/common-issues.md` covers common issues, `troubleshooting/version-drift.md` covers version drift, and `troubleshooting/deprecated-and-contradictions.md` covers deprecated items and contradictions.

*Which React Native versions does the skill say are supported?*
It relays what the docs current at the time noted, namely support up to React Native `0.75.4`. That figure reflects those docs when the skill was written.

*Does an Expo app work with the Zoom Meeting SDK for React Native?*
The skill states that Expo is not supported.

*What sequence should an embedded meeting follow?*
The skill's lifecycle runs init -> auth -> join/start -> in-meeting -> cleanup. Initialization precedes authentication, the app then joins or starts a meeting, the in-meeting stage follows, and cleanup comes last. A developer tracing a failure can note which of these five stages the app reached. The stages are set out in `concepts/lifecycle-workflow.md`.